# What Claude Tag remembers in a private channel

Claude Tag places Claude in a team's channels, where it keeps notes on what it learns. Two kinds of notes matter for a private channel. *Workspace notes* are those Claude has saved in public channels. *Channel notes* belong to the private channel itself.

Knowledge moves between them in one direction. A private channel draws on the workspace notes, so a group there benefits from what the workspace has already taught Claude in public. Nothing travels back: what Claude learns in the private channel is stored in that channel's notes only and never enters the workspace notes. A detail from a legal discussion in a private channel therefore cannot turn up in a different team's channel.

The same separation governs requests. Only the channel's members can have Claude read the channel or act in it. When Claude is addressed from another channel or from a DM, it treats the private channel as nonexistent, and this covers the channel's tools and its memory as well as the channel itself.

Inside the boundary, the kinds of work are the ones a public channel offers. Members get threads that any of them can correct or carry on. Claude works from the channel's history and from the tools connected to it, and both untagged replies and routines are available. The difference from a public channel lies in who the work is for, namely the members of the private channel alone.